# Comparison: Statistics, Status, Progress and Logs in the Zoom Video SDK for Linux

The Zoom Video SDK for Linux (C++) describes what is happening in an application through several kinds of data. The table compares the structs involved.

| Kind | Struct | Fields |
|---|---|---|
| Session statistics | `ZoomVideoSDKSessionAudioStatisticInfo` | `frequency`, `latency`, `Jitter`, `packetLossAvg`, `packetLossMax` |
| Session statistics | `ZoomVideoSDKSessionASVStatisticInfo` | `frame_width`, `frame_height`, `fps`, `latency`, `Jitter`, `packetLossAvg`, `packetLossMax` |
| Video statistics | `ZoomVideoSDKVideoStatisticInfo` | `width`, `height`, `fps`, `bps` |
| Share statistics | `ZoomVideoSDKShareStatisticInfo` | `width`, `height`, `fps`, `bps` |
| Status | `ZoomVideoSDKVideoStatus` | `isOn`, `hasSource` |
| Status | `ZoomVideoSDKAudioStatus` | `isMuted`, `isAudioConnected`, `audioType` |
| Capability | `VideoSourceCapability` | `width`, `height`, `frame` |
| Progress | `FileTransferProgress` | `transferredSize`, `totalSize`, `percentage` |

Only the two session structs report latency, jitter and packet loss. The video and share statistics structs have identical fields and are the ones that carry `bps`. Status structs mostly hold yes-or-no answers; the exception is `audioType`, of type `ZoomVideoSDKAudioType`. In `VideoSourceCapability`, `frame` is the FPS. File transfer progress gives two sizes plus `percentage` as a float.

Logs work differently. They are configured at start-up through the `enableLog` and `logFilePrefix` fields of `ZoomVideoSDKInitParams`, and handled through methods of the main interface `IZoomVideoSDK`: `exportLog()` returns `const zchar_t*`, and `cleanAllExportedLogs()` returns `ZoomVideoSDKErrors`. The same group of utility methods includes `getSDKVersion()`, which returns `const zchar_t*`. Separately, the SDK's vector collection class is `IVideoSDKVector`.